**Q: I'd like to edit the allowed hosts in Claude Desktop on 3P from the app rather than in a file. Where do I click, and can I put it back to unconfigured later?**

Use the in-app configuration window of Claude Desktop on third-party (3P). The egress allowlist, `allowedEgressHosts`, appears there as **Allowed egress hosts**:

1. Go to **Capabilities**.
2. Edit **Allowed egress hosts**.
3. Click **Apply Changes**.
4. Click **Save & Restart**.

You can unset the key again, but deleting the hosts isn't enough, because removing the last one leaves an empty list. Once the list is empty, select **Not set**. The difference matters in Code sessions, where an unset key can act differently from an empty list.